Erasing a device's stored BLE bonds is requested by the Claude desktop app with `{"cmd":"unpair"}`, and the device confirms with `{"ack":"unpair","ok":true}`. Setting the display name works the same way through `{"cmd":"name","name":"Clawd"}`, as does setting the owner name through `{"cmd":"owner","name":"Felix"}`, each acked under its own command name. A request for device state, `{"cmd":"status"}`, is answered with a status response instead. All four belong to the command set of the Hardware Buddy BLE Protocol.